**Am I right that Cowork plugins only work for a few business functions like sales and legal?**

That is mistaken. Anthropic says that Cowork plugins, which are bundles of skills, connectors, slash commands, and sub-agents, work for any use case. Sales, legal, and financial analysis are the examples that the company gives of where plugins are especially powerful, namely in tailoring Claude to a specific job function. They are illustrations and do not mark a limit. The 11 plugins that Anthropic open-sourced when it added plugin support show a wider range, since they include Productivity, Enterprise search, and Biology research alongside Sales, Legal, and Finance.